**Searching only the folder a pattern names**

A pattern such as `src/**/*.ts` begins with a folder name, and restricting the search to that one folder saves time in a large repository. Claude Code, Anthropic's agentic coding tool, adopted this behavior in version 2.1.336, whose changelog lists it as a speed improvement to Glob for large repositories whenever the pattern names a folder.